**Functional improvements proposed for the `calculator` tool**

The Feedback entries in the Claude Cookbook "Tool evaluation" sample report (Python notebook, September 10, 2025, agent loop set to `claude-sonnet-4-6`) proposed new capabilities for the sample `calculator`. The agent asked for common math and statistics functions: `round()`, `sum()`, `mean()`, `std()`, `log`, `exp`, `sqrt`, `math.floor()` and `math.ceil()`. It also suggested a parameter for decimal precision, variable assignment with multi-line operations, and specialized calculations such as standard deviation or pH. These were suggestions, not features the tool had.